**My Claude Messages API request with async tools started returning 400 after I listed models in `fallbacks`. What should I check?**

Check whether every listed model supports async tools. Server-side fallback works with async tools, but with limits. When a request has the wait tool, a running result (for a call still in progress), or a late result (sent afterward for such a call), each model that you list in `fallbacks` must support async tools. One model without support is enough for the request to return a 400 error.

Moving the fallback logic into your own code doesn't remove the requirement. A model that you fall back to on the client side must support async tools too.